A team building a code-review helper has settled on Claude Mythos Preview and wants the model to read the release notes and READMEs that contributors link in pull requests. The team has not yet decided which platform to call the model through.

Reading linked pages is the job of the web fetch tool, which retrieves the full content of specified webpages and PDF documents. In general the tool is offered on four platforms, but for Claude Mythos Preview (`claude-mythos-preview`) it is available on the Claude API and Microsoft Foundry. Those two are the platforms for the team to choose between.

On the Messages API, the tool is added to the request's `tools`, for example in Python:

```python
tools=[{"type": "web_fetch_20260318", "name": "web_fetch"}]
```

On Microsoft Foundry, hosting matters: deployments hosted on Azure support only `web_fetch_20250910`, while deployments hosted on Anthropic support all versions.